**Q: I assumed my Claude Data dashboard updates itself every night like a cron job. Is that how refresh works?**

It isn't. Claude Data doesn't refresh dashboards on a schedule. Claude refreshes a dashboard's data when two things are true: someone opens the dashboard, and the data is due for a refresh. The **Refresh data** feature intelligently re-queries for data based on a specified interval and on user access patterns, so how people use the dashboard plays a part along with the interval. To see how current a number is, look at the chart itself, since each chart shows when its data was last refreshed.